Scripts that save an `apc_` credential ID can depend on it as long as secrets are rotated by API update, which leaves the ID alone. The saved value goes stale if a colleague replaces the secret in claude.ai: a new ID is issued, and the old one answers with `404`. To recover, look through the credentials of the Claude Tag Bundle with `client.beta.organization.claude_tag.bundles.credentials.list` in the Python SDK. The Claude Tag API is in beta and restricted to Claude Enterprise organizations.